**Following a connector request from ask to outcome**

Tracing a Claude Enterprise connector request through the Compliance API's Activity Feed takes three filters. The member's ask in claude.ai shows up as `admin_request_created` with `request_type` `enable_connector`. A key's approval, or a denial from a key or an owner, shows up as `admin_connector_request_resolved`. Owners approve by adding the connector in claude.ai, which normally leaves just one entry, so skipping the third filter can hide their approvals. That entry, also written when a key's approval adds the connector, is `mcp_server_created`. Key decisions go through the beta Connectors API, unavailable with HIPAA readiness enabled.